The AWS profile on a developer's machine says `us-west-2`, yet the TypeScript service behind her pet-sitting marketplace sends its Claude requests to `us-east-1` on Amazon Bedrock. She never wrote that region anywhere.

It is the default of the `AnthropicBedrock` client in `@anthropic-ai/bedrock-sdk`. With no `awsRegion` option, the TypeScript SDK looks at the `AWS_REGION` environment variable, and if that is absent it uses `us-east-1`. It never consults `~/.aws/config` for the region. The Python `AnthropicBedrock` client differs here: it does read the region from that file.

There are two fixes. Export `AWS_REGION` wherever the service runs, or set the option in code:

```typescript
import AnthropicBedrock from "@anthropic-ai/bedrock-sdk";

const client = new AnthropicBedrock({
  awsRegion: "us-west-2"
});
```

Either one sends the `bedrock-runtime` requests to the intended region.